The `/pre-meeting` skill of Anthropic's Claude for Financial Advisors plugin requires the advisor's agreement before a portfolio is saved to the portfolio analytics platform (for example BlackRock Advisor Center), but it also states that "A run that saves nothing asks nothing". Four kinds of run fall under that line: one that analyses a portfolio already saved, one where the platform isn't connected, one with no holdings to build from, and one whose security search failed. In those runs Claude is not to raise the save question.